Deciding whether an employee has overdrawn paid time off (PTO) requires a balance to compare against, and an estimate built from accrual rules is never accepted for it. Only the number held by the payroll system counts: Gusto's `get_time_off_balances`, or the policy balances in QuickBooks Payroll. If PTO taken exceeds that number, the business owner receives a flag. The check is one of the pay setup anomalies in payroll-prep, a skill of Anthropic's Small Business plugin.